When a user's work shifts, the practice profile that guides the Legal Builder Hub plugin's skill recommendations can be brought up to date in either of two ways. The user can open the `CLAUDE.md` file under `~/.claude/plugins/config/claude-for-legal/legal-builder-hub/` and change it by hand. Alternatively, this plugin from Anthropic's claude-for-legal repository lets the user repeat the setup interview by running `/legal-builder-hub:cold-start-interview --redo`.